**Worked example: a study plan for a team lead adopting Claude Tag**

Priya leads a team whose Slack workspace has just gained Claude Tag, the product that lets people tag Claude in Slack to delegate work. She has three hours to prepare before introducing it, and she wants to use Claude Academy material. Here is how she fills the time.

**First, the foundation (2.5 hours).** She takes the course "Introduction to Claude Tag," made up of 11 lessons and 1 quiz. From it she learns where to hand Claude Tag work, how to steer and correct it, and which habits help her and her team get more out of it as time goes on.

**Second, the organizational view (10 minutes).** Neighboring teams are interested too, so she goes through the tutorial "Best practices for using Claude Tag." It covers what using the product across an organization involves: setting up where it has context, writing a task that goes well, and progressing from one-off requests to work it runs on its own.

**Third, material for a demonstration (9 minutes).** She needs something concrete to show. The tutorial "Tasks to try with Claude Tag in your workspace" catalogs tasks to hand over once the product is in a workspace, pairing each one with its starting prompt and with what comes back. She picks two to try in front of the team.

**Total.** The three items add up to 150 + 10 + 9 = 169 minutes, or 2 hours 49 minutes, which leaves 11 minutes of her three hours.